**Q: Poking around my Claude Code projects folder, I found files with "orphaned" and "superseded" in their names. They don't show up when I go to pick a session. Is something corrupted?**

Those files are earlier transcripts of a session that Claude Code set aside instead of overwriting or deleting them. They sit under `~/.claude/projects/<project>/` and use one of two name patterns:

```
<session>.orphaned-<timestamp>-<suffix>.jsonl
<session>.jsonl.superseded-<timestamp>
```

Their absence from the session picker is expected: set-aside transcripts don't appear there. They are also temporary. Claude Code's automatic cleanup deletes them once they are older than the `cleanupPeriodDays` retention setting, which defaults to 30 days.